**More IAM roles, same 403**

An administrator keeps granting broader IAM roles to a caller of Claude Models on Google Cloud (Anthropic managed), and the 403 stays. Roles can't help when the request targets a route that Google Cloud doesn't offer, so the thing to examine is the path in the request. The sign of this situation is a 403 that reads `Permission 'UNKNOWN' denied`.